**Wording that stays stable across a Claude financial analysis**

A financial analysis with Claude often runs over several prompts, with each step building on the previous one. Across those steps, avoid switching labels for a metric or concept that you have already named. Once you have called a figure free cash flow, refer to it that way until the work is done. Among the tips for efficient financial prompting, this one is to use consistent terminology throughout.